# How to Start a New Project in the Long-Horizon Coding Agent Demo

Anthropic's `riv2025-long-horizon-coding-agent-demo` is an autonomous agent that builds full-stack applications from GitHub issues. It was built for the AWS re:Invent 2025 demo and is now archived and no longer maintained. Its CLAUDE.md gives four steps for pointing the agent at a new project.

**1. Write the specification.** Create `prompts/{project-name}/BUILD_PLAN.md` containing the full specification.

**2. Add optional files.** The project folder can also hold `EXAMPLE_TEST.txt`, `DEBUGGING_GUIDE.md` and `system_prompt.txt`.

**3. Rebuild and push the Docker image.** The Dockerfile line `COPY prompts/ ./prompts/` bakes the prompts into the image at `/app/prompts/`. Merging the new plan to `main` is therefore not enough to update the running agent. Run `make show-config` to find the URI of ECR, the AWS container registry, and then log in, build and push:

```bash
aws ecr get-login-password --region us-east-1 --profile default | \
  docker login --username AWS --password-stdin <ECR_URI>
docker build --platform linux/arm64 -t <ECR_URI>:latest .
docker push <ECR_URI>:latest
```

**4. Launch.**

```bash
make launch PROJECT_NAME={project-name}
```

The demo's GitHub workflows also depend on three labels, and they fail silently if `agent-building`, `agent-complete` or `tests-failed` does not exist in the repository. These commands create them:

```bash
gh api repos/OWNER/REPO/labels -f name="agent-building" -f color="FBCA04"
gh api repos/OWNER/REPO/labels -f name="agent-complete" -f color="0E8A16"
gh api repos/OWNER/REPO/labels -f name="tests-failed" -f color="D93F0B"
```